`async_tools` is returned in Claude Managed Agents session responses, which makes it the field to check when your code handles a session that it didn't create. Its value tells you whether the agent can keep working while tool calls run, and that affects how the client must answer calls. One exception needs care: a self-hosted Claude Managed Agents server leaves the field out of its responses, and reading it there throws an error in the Java, C# and PHP SDKs.